The merger-model skill in Anthropic's anthropics/financial-services repository has a specific note for stock deals, where the acquirer pays with its own shares. It tells Claude to use the acquirer's current share price for the exchange ratio, the number of acquirer shares given for each target share. It also tells Claude to note the dilution that results from the new shares being issued.